A beta label settles nothing about whether a Claude Enterprise feature is protected by the organization's own key. Two beta features, design systems and Claude Science, get that protection, while two others, Claude Code contribution metrics from GitHub and Claude Security, stay off regardless of settings. Other beta or research preview features may lack coverage or break. Before adopting customer-managed encryption keys (CMEK), go through the published list of features that turn off or change with your team, and keep in mind that it doesn't name every affected feature.